**Telling `#87867F` from `#73726C`**

Two similar hex codes are easy to mix up when matching a design. `#87867F` outlines the light version and `#73726C` outlines the dark version, each as a 1-pixel solid border. The logo needs no such choice, because `#D97757` is right for both. These are colors of the Claude button for sign-in and Linked billing in Claude Platform OAuth (beta), whose CSS draws the edge from a variable and the logo from a fixed value:

```css
.claude-button { border: 1px solid var(--claude-button-border); }
.claude-button path { fill: #D97757; stroke: none; }
```